A robotics lab wants the frontier Claude model for tricky changes to its control software, but the grant budget is tight. Claude Fable 5.2 is that model, and effort, the Claude Platform setting that exchanges cost for intelligence, moves its price a long way.

Anthropic ran Claude Fable 5.2 alone on its internal agentic-coding benchmark, 370 repository tasks with one attempt each. At `low` effort it scored 88.9% for $1.05 USD per attempt. At `high`, which is its default on the Messages API, it scored 93.5% for $5.39 USD per attempt. The higher setting added 4.6 points at about five times the cost. A Messages API request that leaves effort unset runs Claude Fable 5.2 at `high`, so the lab has to select `low` explicitly to test the cheaper level on its own repositories.